Over a growing season, a greenhouse supplier's watering-plan agent collects notes about which beds dry out fastest, and it reads them again on later jobs. The team uses Claude Managed Agents (beta) through Claude Platform on AWS and keeps those notes in memory stores. Someone suggests running the agent's commands on a spare company server.

That move would cost the agent its notes. On Claude Platform on AWS, and equally on Claude Models on Google Cloud (Anthropic managed), only sessions in a cloud environment can use memory stores. A self-hosted sandbox, where a worker program that you run executes the bash and file tools, has no access to them on those two platforms.

The team should keep the cloud environment. Anthropic then runs a fresh Linux container for each session and mounts the memory stores at `/mnt/memory/`.